A real-estate listing writer built in Python has calls to Claude scattered across many functions. Its author has switched to a key that spans the whole organization, and she dreads editing every call to say which workspace it belongs to.

With a Developer API key scoped to the organization, each Claude API request needs the `anthropic-workspace-id` header. The Python SDK lets her set it at two levels. `extra_headers` applies to a single request, and `default_headers` applies to everything one client sends, which suits her case.

```python
client = Anthropic()

# One request:
message = client.messages.create(
    model="claude-opus-5-6",
    max_tokens=1024,
    messages=[{"role": "user", "content": "Hello, Claude"}],
    extra_headers={"anthropic-workspace-id": "wrkspc_01AbCdEfGhJkLmNpQrStUvWx"},
)

# Every request from this client:
workspace_client = Anthropic(
    default_headers={"anthropic-workspace-id": "wrkspc_01AbCdEfGhJkLmNpQrStUvWx"},
)
```

A key scoped to one workspace needs neither setting.